**Same time, in force, but the statuses disagree**

Your newest stored `renewed` activity says `completed`. The Compliance API's Security posture endpoint shows an `attested_at` equal to its `created_at` (parsed as times, never string-compared) and `state` `in_force`, yet `status` is `attested_accepted_risk`. That status and `failed_check_accepted_risk` belong with `accepted_risk`; `completed` needs `attested_completed`, and `control_failed` has no partner. The verdict is Look into, and it goes to Anthropic support once if the organization's next read shows it again. Had the statuses paired, this would be a Match. The rule covers `attested` and `changed` activities too.